While reading stored conversations from a back-office assistant, a QA engineer notices a system message sitting in the history of sessions run on `claude-opus-5-5`. Sessions on an older model show none, and the checks she expected to see seem inactive on the new one.

Both differences are by design in the anthropics/commerce-agents repository, which runs one turn loop for the Claude 5.5 models and another for earlier models. Per-request context is delivered on the 5.5 models as a system message kept in the stored conversation; on earlier models it is sent as a second system block instead.

The grounding gates and the merchant agent's staging reminder follow the same split: they are off for the 5.5 models and on for earlier models. The config's `append_only_history`, true for models after Claude 5.0, decides which of the two loops applies.